**Q: Claude Approvals is green but GitHub won't let me merge. I thought a passing Approvals check was all I needed?**

A pass from Claude Approvals, the check that reports who still has to approve a pull request, doesn't override GitHub's own branch rules. Look at GitHub's merge box and read the rule it names.

When that rule asks for a review, your GitHub branch rules require a review that the Approvals policy doesn't. To satisfy it, have someone other than the pull request's author approve in a GitHub review.